Omar runs engineering for an online bookstore whose recommendation feature uses the Claude API. Last week he suspected a leaked credential, so he logged into the Claude Console, opened the API keys page at platform.claude.com/settings/keys, chose "Delete API key" from the three-dot menu beside the key, and made a new one with "Create key." He stored the replacement in a secrets management system. Today he still sees API activity that he can't account for.

At this point the right move is to contact Anthropic's Support team. Anthropic directs users there when suspicious API activity continues after a compromised key has been revoked. The same route applies to other concerns, so Omar can also bring Support any remaining worries about the incident even if the unexplained activity stops.